**Create if missing, update if present**

Each release of a weather-alert service should make sure its agent's runtime setup exists and is current. The deploy script now creates a new one every time, leaving duplicates, and the developer's attempt to edit an existing one assumed a `PUT` verb.

In Claude Managed Agents (beta), that setup is an environment, which sessions reference. Four endpoints cover the script's needs:

```http
GET  /v1/environments
POST /v1/environments
GET  /v1/environments/{environment_id}
POST /v1/environments/{environment_id}
```

She lists environments with the first and creates one with the second when none matches. Otherwise she retrieves the match by ID and updates it with `POST` to that same path. Requests need `anthropic-beta: managed-agents-2026-04-01`, `anthropic-version` and an API key. Python and TypeScript offer `list`, `create`, `retrieve` and `update` under `client.beta.environments`. Most users should instead keep environments as version-controlled files synced with the `ant apply` CLI command.